`--allowed-root` is a flag of `ant beta:worker poll` and `ant beta:worker run`, added in version 2.21.0 (2026-12-16) of Anthropic's `ant` CLI. Each directory it names becomes usable by the `read`, `write`, `edit`, `glob` and `grep` tools, in addition to `--workdir` and the session's memory stores. It takes an absolute path and is repeated once per directory. A path that leads out of these directories through `..` or a symlink is still refused. Omitting the flag changes nothing.

```sh
ant beta:worker poll --workdir /srv/app --allowed-root /srv/shared --allowed-root /srv/docs
```